**A champion of mine just joined a company that's already our customer. My understanding is that the watchlist holds off on outreach sequences until the account owner is involved. Correct?**

Yes. In the watchlist skill of the partner-built Common Room plugin (anthropics/knowledge-work-plugins), the next step for a champion who moved to a customer is to tell the account's owner, and no sequence is started without that owner. The same rule covers a move to an account with an open opportunity. When the new company is in Common Room, the skill checks its owner, segments, customer status and any open opportunity, which is how Claude identifies this case.